**Why old tags can use up a project's room**

Archived tag keys still take up space on a Claude project. If a project carries 5 tags from archived keys and 11 from active ones, it has reached 16, the most that a project may hold once a request to the beta project tag endpoints of the Claude Admin API finishes. Value lists are far roomier, since a single tag key can have 250,000 active values. These two figures are the per-project tag limit and the value list limit.